Claude Opus 5.6 and Claude Fable 5.2 come with a step to take before adoption for one group of customers. An organization that uses zero data retention should check Anthropic's data retention requirements before it chooses either model. This holds even though Claude Opus 5.6 is the recommended starting point for most workloads and Claude Fable 5.2 is the recommended model for demanding reasoning.